**`text`, `image` and `audio` blocks in MCP sampling**

A `text` block in a Model Context Protocol (MCP) sampling message puts its string in a `text` field. The `image` and `audio` blocks put base64-encoded content in `data` and state the format in `mimeType`. Sampling, the feature that lets servers request LLM completions via clients, is deprecated as of protocol version `2026-07-28`.

```json
{ "type": "text", "text": "The message content" }
```

```json
{ "type": "image", "data": "base64-encoded-image-data", "mimeType": "image/jpeg" }
```

```json
{ "type": "audio", "data": "base64-encoded-audio-data", "mimeType": "audio/wav" }
```